**Decision guide: how many Agent Skills to load in a Claude API request**

Agent Skills are workflow instruction packages for Claude, each with metadata consisting of a name and a description. Two limits govern how many to load together, one fixed and one measured.

**The fixed limit.** A Claude API request supports a maximum of 20 Skills.

**The measured limit.** Every Skill's name and description competes for attention in the system prompt. Too many active Skills put recall at risk: the right Skill might not be selected, or relevant ones might be missed entirely. Your evaluation suite, the test queries submitted with each Skill, shows where this starts. Measure recall accuracy as you add Skills, and stop adding when performance degrades.

**If you are creating the first Skills for a team,** build narrow, workflow-specific ones and avoid broad, multipurpose designs. Consolidation into role-based bundles comes later, as patterns emerge across the organization.

**If a role needs more Skills than one request supports,** consider two options:

- Consolidate narrow Skills into broader ones.
- Route requests to different Skill sets based on task type.

**If you choose to consolidate,** evaluate first. Merge only when the combined Skill's evaluations confirm performance equivalent to the individual Skills it replaces.

**If evaluations show coexistence conflicts,** meaning that one Skill degrades another, either consolidate the overlapping Skills or narrow their descriptions.